**Q: I changed a write-only value on my `anthropic_beta_deployment` and Terraform didn't pick up the change. What am I missing?**

You also need to change the argument's `_wo_version` companion. In the Anthropic Terraform provider's `anthropic_beta_deployment` resource, write-only arguments are never stored in Terraform state or shown in plan output. Terraform cannot see when a write-only value changes, so editing the value alone is not enough to send it. Update the value and its `_wo_version` companion together, and the new value is sent. There is a version requirement too: setting a write-only argument needs Terraform 1.11 or later.